**Q: Our team uses Claude through the Anthropic-managed offering on Google Cloud. Do I just hit api.anthropic.com with an Anthropic key to download an eligibility list file?**

On Google Cloud (Anthropic managed), both the URL and the credential are different. The request goes to `claude.googleapis.com`, and the bearer token comes from `gcloud`:

```bash
curl https://claude.googleapis.com/v1/projects/$ANTHROPIC_GOOGLE_CLOUD_PROJECT/locations/global/claudeOrganization/invoke/v1/user_profiles/eligibility_lists/$ELIGIBILITY_LIST_ID/content \
    -H 'anthropic-version: 2026-10-21' \
    -H 'anthropic-beta: platform-efs-attestation-2026-11-05' \
    -H "Authorization: Bearer $(gcloud auth application-default print-access-token)"
```

The path includes your project, `ANTHROPIC_GOOGLE_CLOUD_PROJECT`, and the version's `elst_...` ID as `ELIGIBILITY_LIST_ID`. The Download Eligibility List endpoint is in beta, so keep the `anthropic-beta` header. Only platforms that Anthropic has approved for this can call it.